Months ago, a construction-scheduling startup tuned its assistant on Claude Sonnet 5.5 and wrote the winning settings into a config file. Some endpoints name an effort level, and others leave it out. The team is now moving to Claude Sonnet 5.6 and would like to skip another round of testing.

Both kinds of endpoint need a retest. Effort levels, which set how many tokens the model spends, are calibrated differently on Claude Sonnet 5.6 than on Claude Sonnet 5.5, so the old tuning results do not carry over. Endpoints that omit the level change as well: Claude Sonnet 5.6 defaults to `medium`, one level below earlier Sonnet models that support effort.

If testing shows that only a few turns of a planning chat need more depth, per-message effort helps. On supported platforms it changes the Claude Sonnet 5.6 level mid-conversation and keeps the prompt cache.